"I'd have to ask" counts as a complete answer to any commercial rate question in the Claude for Manufacturing `onboarding` skill, which expects to hear it throughout that group. Claude records a marked placeholder with its assumption and puts the item on the gaps list of missing setup information, naming the rate but never its value. When the real value arrives later, for example through a request like "update our labour rate", the rate becomes confirmed and drops off the gaps list.